**Money is limited, actions are not**

An agent on Claude Managed Agents (beta) can run commands or change records with whatever tools it holds for as long as its spend is under the cap. At the cap, the session pauses along with every one of its threads, though in-progress requests can finish. That spending control is the session budget. When the cap is set on a deployment, each session it launches is capped separately at that figure, and the setting is called a deployment budget. Neither one governs the agent's behavior.